A stop reason for the case where the model's context window is exceeded became part of Anthropic's Ruby SDK on 2026-07-23. It shipped in version 1.58.0, between version 1.57.0 on 2026-07-22 and version 1.59.0 on 2026-07-24. The exact value that Ruby applications compare against is `model_context_window_exceeded`.